`RetentionKey` is the KMS key that encrypts a customer-held Amazon S3 bucket in the Enterprise Frontier Safeguards (EFS) CloudFormation template for Claude Platform. The verify, transcripts and review roles may use it for `kms:GenerateDataKey` and `kms:Decrypt`, but only via S3 in the stack's region. Among those three, the verify role alone also holds `kms:DescribeKey`, through the statement `DescribeBucketKey`. The regional S3 limit comes from this condition:

```yaml
Condition:
  StringEquals:
    kms:ViaService: {"Fn::Sub": "s3.${AWS::Region}.${AWS::URLSuffix}"}
```